The Activity Feed and the transparency log (beta) both hold Access Transparency events in the Compliance API, under different retention rules. Feed activities are retained for 6 years. The log has no expiry, and its entry bundles keep each event's leaf fields, the serialized fields committed to the log, for as long as the log exists. Deleting the organization does not remove the log. Anthropic does not delete its entries, and customers have no way to delete or amend one, since the transparency log endpoints are read-only.